One command is often not the end of a shell task. Once it sees output from the Claude API bash tool, Claude may ask for a further command in the same session, or it may complete its answer. Each time a command is requested, execute it and append a `user` message carrying the `tool_result` to the existing conversation, right after the assistant message that held the `tool_use` block. The Python request still declares the tool:

```python
tools=[{"type": "bash_20250124", "name": "bash"}]
```

Keep repeating this run-and-return cycle for as long as the response's `stop_reason` is `tool_use`.